# Questions an administrator asks before rolling out AWS credentials in Claude Desktop on 3P

The keys discussed here configure AWS sign-in and credential files for Claude Desktop on 3P (third-party inference). The Bedrock Mantle provider ignores `inferenceBedrockSso*`, `inferenceBedrockProfile` and `inferenceBedrockAwsDir`.

**Which permissions do users need?**
`inferenceBedrockSsoRoleName` (string, since 1.6259.0) holds the name of an IAM Identity Center permission set, the one that allows users to run Claude in the account that `inferenceBedrockSsoAccountId` identifies. Grant it `bedrock:InvokeModel*` for Bedrock. For Claude Platform on AWS, grant `aws-external-anthropic:CreateInference`, `sts:GetWebIdentityToken` and `sts:TagGetWebIdentityToken`.

**Which AWS files does a Code session over SSH read?**
It reads them on the host, from the same folder that `inferenceBedrockAwsDir` names, under the user's home folder there. Two situations call for a launcher. One is a folder that isn't inside the home folder on the user's own computer. The other arises when `inferenceBedrockProfile` is unset: the session then uses the `default` profile, but never the one in `~/.aws`, so that folder needs a launcher as well.

**Can a bootstrap server set these keys without the user's approval?**
By default it can't, unless machine-scoped device management set that server's address. Otherwise the delivered value takes effect only once the user approves it. The `trustBootstrapDelivery` key overrides that default. This "Consent required" behavior covers `inferenceBedrockSsoStartUrl`, `inferenceBedrockSsoRegion`, `inferenceBedrockSsoAccountId`, `inferenceBedrockSsoRoleName`, `inferenceBedrockProfile`, `inferenceBedrockAwsDir` and `inferenceBedrockAwsCliPath`.

**Do other delivery methods require approval?**
No. Values that come from an MDM profile, the Enterprise Admin Console or the local configuration file apply without it.